**Q: Am I right that the marketing-claims-review skill follows our own company policy on competitor comparisons, rather than one fixed rule?**

Yes. The skill, which is in the product-legal plugin of Anthropic's claude-for-legal repository, directs Claude to the comparative claims policy kept in the plugin's configuration file:

```
~/.claude/plugins/config/claude-for-legal/product-legal/CLAUDE.md
```

Comparative claims are those that name a competitor or imply one. If the policy in that file is "never", Claude is instructed to flag every comparative claim in the copy. If the policy is "allowed with substantiation", Claude is instructed to check whether the substantiation exists.